**Q: My computer use agent's tool version isn't accepted by the Claude model I upgraded to. What should I send now?**

You have two routes out of that 400 error, and both come down to sending a version that the model accepts.

The first is the computer use toolset. If your model supports it, swap `computer_20251124` or `computer_20250124` for `computer_toolset_20260801`. Renaming the type is only the first step: the migration from `computer_20251124` involves other changes, which you also need to make.

The second is an earlier computer use tool version. This works only when one is listed for your model on your platform, so check both. Claude Opus 5.5 on the Claude API, for instance, does not accept `computer_20251124`.